Invites already work in a law firm's Python provisioning tool through `client.organization.invites`. The developer now searches that same namespace for a way to manage practice-area teams in Claude Enterprise and can't tell where those calls are.

The Anthropic Python SDK puts Claude Enterprise groups in its beta namespace. `client.beta.organization.rbac_groups` acts on the group itself with `retrieve`, `create`, `update` and `delete`. One level down, `client.beta.organization.rbac_groups.members` acts on who is in the group with `list`, `add` and `remove`.

```python
import anthropic

client = anthropic.Anthropic()
groups = client.beta.organization.rbac_groups

group = groups.create(name="Litigation")
groups.members.add(group.id, user_id="user_01AbCdEfGhIjKlMnOpQrSt")
print(groups.retrieve(group.id).name)
```

These methods call the Admin API, so the client needs an Enterprise Admin API key. Reads use the `read:rbac_groups` scope and changes use `write:rbac_groups`. Claude Console organizations can't use them, because groups are available only to Claude Enterprise.